An operations administrator at a research lab, Daniel, notices a job waiting in the queue although nobody started a new session that morning. A colleague had merely sent a message to a session that had sat untouched for a long time. Daniel suspects a bug.

This matches how self-hosted environments on the Claude API behave. A work item, which is a unit of work in such an environment, is queued in two cases: when a session is created, and when a long-dormant session receives new messages. The environment worker polls for work and executes it in a self-hosted sandbox.

To inspect the item, Daniel can call the beta Get Work Item endpoint, `GET /v1/environments/{environment_id}/work/{work_id}`, with a Claude API key. The example response shows a `state` of `"queued"` and a `data` object with type `"session"`.